**Usage that has a project when it occurs**

Project-assigned usage, meaning usage that already belongs to a project at the moment it occurs, is permanent in Claude Platform's Usage and Cost Analytics API reports by project and project tag (beta, header `analytics-usage-cost-2026-08-24`). It remains in that project's rows. The other category, unassigned usage, had no project when it occurred. Only part of that category can move between projects: the unassigned usage from before December 15, 2026 (UTC). Unassigned usage from that date onward stays in the rows with no project.